**Testing a Claude Code value without changing saved settings**

To experiment with a different model or effort level and leave your saved Claude Code configuration alone, supply the value as you launch the session. For the `model` key, either export `ANTHROPIC_MODEL` before running `claude` or add the `--model` flag. For `effortLevel` and `modelSettings`, the dedicated flag is `--effort`. Only some keys have their own flag. The more general option accepts a key written as JSON, though it excludes `Managed` keys, `Global config` keys and some user keys like `prependPlugins`, and it is named `--settings`.